**Q: Since vault calls are Management events, I assumed creating or deleting a memory store would be too. Is that right for Claude Platform on AWS?**

It isn't. All Claude Managed Agents memory store routes are CloudTrail Data events, even the ones that create or remove a store. Each store-level route has its own AWS IAM action under `aws-external-anthropic`. Creating a store with `POST /v1/memory_stores` takes `CreateMemoryStore`, and listing stores with `GET /v1/memory_stores` takes `ListMemoryStores`. On a single store, `GET /v1/memory_stores/{id}` needs `GetMemoryStore`, `POST /v1/memory_stores/{id}` needs `UpdateMemoryStore`, and `DELETE /v1/memory_stores/{id}` needs `DeleteMemoryStore`. Archiving through `POST /v1/memory_stores/{id}/archive` is authorized by `ArchiveMemoryStore`.